The `organization_id` query parameter on List Plugin Marketplaces (`GET /v1/organizations/plugin_marketplaces`, in the Plugins API for Claude Enterprise organizations) is restricted for most keys. Only a `read:org_audit` or `read:compliance_org_data` key created for all of a parent's linked organizations can point it at a child organization. Every other key may supply nothing but its own organization's ID, and naming a different organization returns a 404. For a key with no organization of its own, the parameter is mandatory on each request.